Diligence, a dimension of the 4D Framework alongside Delegation, Description and Discernment, comes down to three practices for a customer-facing AI automation in Claude Academy's course AI Fluency for Small Businesses. The business reviews outputs before they reach customers. It is honest about the role AI plays. It also provides a clear path to a human. The lesson "Tying it all together" lists these practices among its key takeaways.